Video from a colleague's camera isn't showing in the desktop app that Priya inherited at an architecture firm. Before debugging, she wants to know every stage a frame passes through between Zoom's library and the screen.

For a WPF app, the Zoom plugin's UI Integration Guide for Zoom Video SDK Windows lays out four layers.

1. The native C++ SDK, `videosdk.dll`, issues callbacks carrying `YUVRawDataI420` frames.
2. The C++/CLI wrapper, `ZoomSDKManager`, uses `gcroot<T^>` to hold a managed reference from native code and converts YUV to RGB.
3. The C# interop layer, `ZoomSDKInterop`, converts each Bitmap to a `BitmapSource`, the image type WPF uses.
4. The C# WPF layer, `MainWindow`, works with `BitmapSource` and uses the `Dispatcher` to reach the UI thread.

Communication runs in both directions between neighboring layers. Priya can check each one in turn to see where the frame stops.